**Worked example: preparing a shared repository for Claude Code 0.2.108**

Suppose a small team ran Claude Code version 0.2.108 and wanted everyone to work from the same rules and notes. Four features from that release and earlier ones apply.

*Shared rules.* The team lead saves the project's permission rules in `.claude/settings.json`. Version 0.2.67 made that file a place for shared project permission rules.

*Correct tool names.* An older note in the repository refers to LSTool and View. The lead rewrites these as LS and Read, because version 0.2.82 renamed tools for consistency. The lead also records that `--disallowedTools` has been supported since the same release.

*Notes loaded at launch.* The team keeps its conventions in a separate Markdown file and does not want to copy them into CLAUDE.md. Version 0.2.107 let CLAUDE.md files import other files, so the lead adds one line to `./CLAUDE.md`, substituting the real path:

```
@path/to/file.md
```

Claude Code loads that file on launch.

*Working in a session.* A developer opens the project directory and starts the tool:

```bash
claude
```

While Claude is working on a request, the developer thinks of something to add. Since version 0.2.75, pressing Enter has queued additional messages while Claude is busy. Version 0.2.108 went further, letting users send messages to Claude while it works in order to steer it in real time, so the developer can send a correction without waiting for the work to finish.